Consider an application that sends some prompts through the Message Batches API and stores documents with the Files API. Neither is covered by zero data retention (ZDR), and the same is true of Anthropic-hosted stateful applications. For that reason they fall outside Claude Platform's audit record of human access by Anthropic personnel. That record, Access Transparency, excludes every API, feature and product that ZDR does not cover.